A fleet-maintenance company runs everything on AWS, yet its repair-log summarizer was written for the first-party Claude API. The engineers want to call Claude through Amazon Bedrock without maintaining code that translates between request formats.

On April 7, 2026, the Messages API became available on Amazon Bedrock in research preview. The new Claude in Amazon Bedrock (`bedrock-mantle`) endpoint, at `/anthropic/v1/messages`, used the same request shape as the first-party Claude API, so the summarizer's request bodies needed no translation layer. It ran on AWS-managed infrastructure with zero operator access.

Two limits applied at that launch. The endpoint was available in `us-east-1`, and a team had to contact its Anthropic account executive to request access. That changed on April 16, 2026, when Claude in Amazon Bedrock opened to all Amazon Bedrock customers, with Claude Opus 4.7 and Claude Haiku 4.5 available self-serve in 27 AWS regions.